Suppose a member enables a plugin in Claude and a client app later pulls it in through a background sync. The compliance activity feed (`GET /v1/compliance/activities`) holds a `claude_plugin_enabled` entry for this, and no second entry is written for the synced delivery. Two other kinds of fetch also produce no download record: repeated syncs of a plugin, and requests that merely show its files in the browser. All three cases are exclusions from the `claude_plugin_downloaded` activity type, which therefore is not a count of every plugin fetch.